# Choosing an API for bulk Claude work that can wait

Running thousands of evaluation test cases, moderating a backlog of user-generated content, summarizing a large dataset and writing product descriptions in bulk have something in common: there is a lot of work and nobody needs each answer right away. Sending such jobs as individual synchronous Messages requests forgoes a cheaper option. On Claude Platform, high-volume, cost-sensitive work that can wait belongs in the Message Batches API.